Family-history research sessions in a genealogy app stretch over many turns. The archive provider updates its actions whenever it likes, and the developer wants Claude to keep seeing the same set throughout a session. She would also like to cache that part of the prompt.

The app uses the MCP connector, a beta Messages API feature for remote Model Context Protocol (MCP) servers. Beyond `default_config` and `configs`, its `mcp_toolset` has two further optional fields that match these goals. `cache_control` is an object that configures a prompt caching breakpoint for the toolset. `tools` is an array containing a pinned copy of the server's tool list, so server-side changes do not alter what Claude receives mid-conversation.

Pinning needs the `mcp-client-2026-09-15` or `mcp-client-2026-11-21` beta header, and `mcp-client-2025-11-20` does not support it. She should send one MCP header that her platform accepts, since combining `mcp-client-2026-11-21` with another `mcp-client` header returns a 400 error.